A product designer working on a note-taking app with a built-in AI assistant is stuck. Her team argues about whether users should pick documents from a sidebar, type into a search box, or let the app choose relevant material by itself, and someone claims the protocol must dictate the answer.

The Model Context Protocol (MCP) leaves that choice to them. MCP resources, the data that servers share as context for a language model, are application-driven in the 2026-07-28 specification: the host application decides how to bring them in as context, and no particular user interaction model is mandated.

All of the team's ideas are valid. The app could present resources in a tree or list view for explicit selection, let people search and filter the available resources, or include context automatically, using heuristics or the AI model's own selection.